**What if my cleanup script archives the same issuer twice?**

*My teardown job sometimes reruns after a timeout, so it may hit the Claude API's archive call for a federation issuer that it already archived. Will that error out or overwrite the timestamp?*

Neither happens. The Archive Federation Issuer endpoint, `POST /v1/organizations/federation_issuers/{federation_issuer_id}/archive`, is idempotent. When you call it for a federation issuer (a registered external OIDC identity provider) that is already archived, it returns the issuer with its original `archived_at` value. The timestamp keeps showing the first archiving, not the retry, so your job can safely repeat the call. Each attempt still needs an OAuth access token with the `org:admin` scope, since this endpoint doesn't take Admin API keys.